A vendor sells warehouse-scanner software written in Rust. One customer buys its AI through AWS, a second through Microsoft, and a third through Google. The lead developer fears writing a separate Claude client for each account.

The Rust SDK, launched in public beta on December 16, 2026, reaches beyond the Claude API. At launch it also worked with:

- Amazon Bedrock
- Claude Platform on AWS
- Claude Models on Google Cloud, both Anthropic managed and Google managed
- Microsoft Foundry

That list includes options for all three customers, so the scanner software can depend on a single crate, `anthropic`:

```bash
cargo add anthropic
```

Ask the AWS and Google customers which offering they use, because each cloud has two. Since the SDK was a beta, plan for breaking changes in minor releases until version 1.0.